**An unexpected drop in one category**

Scores in one category of a Claude API eval come in far below expectations. The model may really handle those cases poorly, or the eval itself may be faulty. Telling the two apart needs no new run if the harness kept everything exchanged in each trial, including what the grader read and wrote. No other habit does more for debugging an eval than keeping that record, the full per-case trajectory.